# Tenant Restrictions in console-managed Claude Desktop on 3P deployments

Tenant Restrictions limits claude.ai and api.anthropic.com to an organization's own Claude organizations. It takes the place of a network block when a company winds down Claude Enterprise and manages Claude Desktop on 3P (the desktop app on a third-party inference provider) with the Enterprise Admin Console. In that setup, claude.ai, api.anthropic.com, and the hcaptcha.com hosts must not be blocked.